**Q: We haven't picked a hosting platform for Claude yet. Would depending on structured outputs narrow our choices?**

Seven platforms list the feature as stable. Structured outputs, which make Claude's response follow a JSON schema included in the request, have stable status as a feature and on each of the following:

1. Claude API
2. Amazon Bedrock
3. Amazon Bedrock (bedrock-runtime)
4. Claude Platform on AWS
5. Claude Models on Google Cloud (Anthropic managed)
6. Claude Models on Google Cloud (Google managed)
7. Microsoft Foundry

Amazon Bedrock has two entries, the second being bedrock-runtime, and Google Cloud appears in both its Anthropic managed and Google managed forms. The feature also has a list of supported models, which includes `claude-opus-5-6` and `claude-sonnet-5-6`, so check the model as well as the platform.